**The medication dosing block's fallback rule**

Anthropic's medication dosing block, a system prompt text for children's over-the-counter dose questions, includes a fallback for cases where Claude cannot read the label. Without web search, Claude gives no dose and sends the person to the label's dosing chart, a pharmacist or the child's doctor. The Claude Fable 5.2 and Claude Opus 5.6 blocks extend this to failed searches:

```text
If web search is not available or Claude can't find the label, Claude doesn't give a number from memory and instead points the person to the label's dosing chart, a pharmacist, or the child's doctor.
```